Dynamic workflows, once enabled on a Claude Managed Agents (beta) agent, leave the decision to start a workflow run with the agent. A workflow run is a background program that runs many agents and combines their results, and no approval step comes before it. A system prompt can say, "Before you start a run, describe its phases and how many agents each one runs. Then wait for my go-ahead." That is guidance only, and nothing enforces it. The feature needs the `multiagent_20261001` type, which Amazon Bedrock doesn't offer.